**End-customer eligibility for zero data retention on Claude Platform**

A company that builds a product on Claude Platform can offer zero data retention (ZDR) to its own customers, which Anthropic calls end customers. Before making the offer, the company, referred to here as the platform, has to find out which end customers are eligible. Eligibility has two parts, and both must hold: the end customer has a direct agreement with the platform, and it meets Anthropic's eligibility criteria.

The check applies only to certain models. On the models it covers, an end customer that isn't eligible has to be served with standard data retention.

The work falls into three stages. First, the platform checks its end customers against Anthropic's criteria. One way to do this is to match them against Anthropic's eligibility list on the platform's own systems. Second, it separates the traffic of eligible end customers from all other traffic. Third, once it has created user profiles, it marks the end customers that are eligible.

All of these steps are normally due before an end customer is offered ZDR on a covered model. The exception is a model for which Anthropic has given the platform a later date. For that model, the steps are due by that date, although the platform might still need to accept the Platform Zero Data Retention terms before the date arrives.

Some platforms don't follow this workflow at all. When Anthropic has told a platform that its end customers apply to Anthropic directly, the platform follows the separate process for letting end customers apply for zero data retention.